**Q: Suppose I wanted to back up my Canopy data, wipe everything and get it back. What does the plan say should exist for that?**

That round trip is scenario 11 in prompts/canopy/BUILD_PLAN.md, which specifies Canopy in the archived anthropics/riv2025-long-horizon-coding-agent-demo repository. Two exports are required. "Export Project Data" in Project Settings downloads a JSON file, and "Export All Data" under Settings > Data Management downloads a complete backup. An Import function must correctly load a previously exported file. The Clear All Data function, which is guarded by a confirmation, has to reset the app to a fresh state, and the scenario finishes by importing the backup to restore the data.